Creating an end customer account through the Zoom Commerce API uses the scope `zoom_commerce:write:sub_account:admin`. Adding contacts, whether to an existing end customer or to one's own account, uses `zoom_commerce:update:account:admin`. Two read operations share `zoom_commerce:read:account:admin`: fetching the details of a partner, subreseller or end customer account, and listing by account type all accounts associated with a Zoom Partner/Sub-Reseller. These account management scopes are set out in the granular OAuth scopes reference (`granular-scopes.md`) of the Zoom plugin in Anthropic's knowledge-work-plugins repository.